The Claude for Manufacturing `onboarding` skill limits what Claude may take from documents during bulk intake (Step 2). Plant vocabulary and capability cannot come from a single document: Claude needs two consistent sources, and otherwise it asks. A commercial rate found in a file follows Step 10, the step that captures commercial rates. That rate is shown once, only in the internal rates section of the approval draft, with the file name given as its source, and it is written only on a yes.